The family aliases `opus`, `sonnet`, `haiku`, and `fable` in Claude Code resolve to their usual model when the `availableModels` allowlist permits it. On the Anthropic API and Claude Platform on AWS, a blocked usual model is swapped for the newest permitted version of the family, with a notice naming both models. Given `["sonnet", "claude-opus-4-6"]`, `/model opus` and `--model opus` each select Claude Opus 4.6. With no permitted version in the family, the alias is rejected or replaced like any blocked value. Before v2.1.205, that outcome applied even when an older version was listed.